Logs from Amara's internal assistant show status lookups for jobs that never existed. Her Model Context Protocol (MCP) server has dozens of start-and-check tool pairs, and she dreads testing each one.

SEP-1686, the MCP Tasks proposal created 2025-10-20, reported this pitfall of hand-rolled `create`/`get` splitting. One team had to debug a case in which the model hallucinated job names when it had not listed them first. The proposal added that confirming the absence of this problem across a large toolset is time-consuming and error-prone.

Tasks fit because polling no longer depends on an agent. In the SEP-1686 design, a task wraps a request, carries a requestor-generated task ID, and is polled by the requestor. That design is the historical record of the experimental `2025-11-25` feature. Amara should consult the current specification, since the draft moves tasks into the `io.modelcontextprotocol/tasks` extension (SEP-2663).